The Braze connector for Claude includes canvases among its 16 categories of Braze tools, and its marketplace listing shows four canvas tools:

```
get_canvas_list
get_canvas_details
get_canvas_data_series
get_canvas_data_summary
```

All four names begin with `get_`. The connector's limited write support covers content blocks, email templates, and media library asset uploads, and does not name canvases.